Pairing a new thermostat in the middle of a chat makes a smart-home assistant on Claude Opus 5.5 lose its earlier reasoning. The hub's connector re-lists its controls, and the app rebuilds the `tools` array for the next Claude API request.

With preserved thinking on Opus 5.5, the set of `tools` is part of what each `thinking` block's `signature` records. Changing it between requests is an edit, which drops the reasoning (`drop_block`) or fails the request (`error`).

The `inline-tools-2026-09-15` beta offers an append-only form, one that leaves everything already sent unchanged, for three cases: tools learned mid-session, changes to a tool that keeps its name, and connectors that re-list. The thermostat falls under the first and third, and an updated definition for an existing light control falls under the second. Platform availability should be confirmed first, and the result measured like any other scheme.